Claude for Word had a reported problem on Windows that followed the September and October 2026 Microsoft 365 updates. After those updates, some users were missing their chat history and their uploaded skills in the Claude add-in. The report concerned some users rather than all of them. At the time of the notice, Anthropic was working with Microsoft to solve the issue.